**Two-step chaining for constraint violations**

Two-step chaining is a way to fix content from Claude that breaks some of a prompt's rules. In step 1, the developer sends the initial prompt through the Claude API and accepts that the first result might not be perfect and might violate some constraints. In step 2, the developer makes a follow-up request aimed specifically at fixing the issues. That request provides the content Claude just wrote, such as an article, together with targeted revision instructions.